A bioinformatician wants a sandboxed script on Windows kept out of a large data directory, apart from one folder of sample files inside it. He asks which rule wins when allow and deny overlap.

In Anthropic Sandbox Runtime (srt), whose Windows support is alpha, the lists rank as on the other platforms. Access control entries (ACEs) set on an object come before the ones it inherits, so an `allowRead` beneath a `denyRead` directory is readable:

```json
{
  "filesystem": {
    "denyRead": ["D:\\data"],
    "allowRead": ["D:\\data\\samples"]
  }
}
```

Other overlaps resolve differently. An `allowWrite` at or beneath a `denyWrite` path grants `READ|EXECUTE` only. An `allowRead` or `allowWrite` at or beneath a `credentials.files` entry grants nothing. A deny that one command brings in its `customConfig` ranks the same way against the session's grants.